Receiving every activity from Anthropic's Compliance API depends on the client doing its part in pagination. A traversal of the Activity Feed that follows the pages correctly returns each activity no fewer than one time, and a retry after a partial failure may return some again. The promise is stated for that correctly paginated case, so a run that stops before its last page cannot lean on it. This conditional promise is the feed's at-least-once guarantee.